Application code alone answers neither of two questions about a Claude API conversation: whether a library is already trimming its uploads, and whether the API is honoring that. The outgoing request answers the first, since SDK helpers and tool runners may insert a field on their own. The size in bytes of request number two answers the second. The field in question is `thread`, and it turns on a message thread, under which later calls carry only new messages.